Production transcripts and logs are the highest-fidelity source of eval inputs for a Claude application. They may live in Datadog, a database, S3 or a logging endpoint. The `/claude-api build-eval` workflow confirms that the data is usable in practice, beyond being available today, before any sample is pulled. It asks whether a retention policy will force the data's deletion, and whether the data contains personally identifiable information (PII) that cannot sit in a repository.